**Scope of `BetaLocalFilePolicy` (TypeScript: `BetaNodeFilePolicy`)**

`BetaLocalFilePolicy`, named `BetaNodeFilePolicy` in TypeScript, is the file policy shipped with the beta browser toolset of the Claude SDKs. It examines paths on the filesystem of the SDK's process. A remote browser, such as one in another container, reads and writes a filesystem of its own, so this policy gives it no protection, and the SDK cannot tell that the browser is remote. Leave `file_upload` disabled for such a browser unless the driver has its own `BetaFilePolicy` that checks upload paths where the browser runs. Make the browser refuse downloads unless its host has the confined download setup.